`td-comp-architecture` is the component design skill in the TouchDesigner plugin for Claude. Its description lists five topics: baseCOMPs, extensions, custom parameters, parent shortcuts and modularity. According to the plugin's marketplace listing, the skill is to be used when creating COMPs, the TouchDesigner elements its name refers to, or when structuring projects. It is one of six skills that the plugin includes.